**We're about to sign off on a Claude-based legal summarizer, and QA wants pass/fail rules. Why can't I hand them one number, and what do I give them instead?**

Summaries resist a single score. Judging their quality is notoriously hard, clear-cut objective metrics are often missing, and the process can be highly subjective because readers value different things in a summary. Agree on success criteria before you build, so that QA knows what to look for. Six are worth considering when you assess Claude's legal summarization:

1. Factual correctness
2. Legal precision
3. Conciseness
4. Consistency
5. Readability
6. Bias and fairness

These are suggestions to choose from, so pick the ones that matter for your documents and your readers.